**Our admin added a Google Cloud connection while I was mid-conversation with Claude in Slack. New threads work fine, but my old one doesn't seem to know about it. Do I have to abandon it?**

No. In Claude Tag, new threads pick up a Google Cloud connection on their own, which is what you're seeing. In a thread that's already running, first ask Claude to use Google Cloud. If Claude still can't, send this in that same thread:

```text
@Claude !restart
```

Claude then continues from a fresh session with your organization's current configuration. The connection works only in channels where its bundle applies, and only in agent sessions such as a Slack channel, not in a personal session such as a direct message with `@Claude`.